**Two ingredients of a 400 error: changed turns and returned thinking blocks**

A request to Claude Opus 5.6 can come back with a 400 error when two things happen together. First, the request includes thinking blocks, meaning the model's thinking from previous responses, passed back along with the conversation. Second, a turn from earlier in that conversation has been edited. A chat product that lets users revise a past question and resend the history is one place where both can meet. The Claude Platform documentation explains this behavior of `claude-opus-5-6` under the name preserved thinking.